Stopping a reply partway through does not make the message free in Claude for Government: a response that is canceled or closed mid-writing is still charged to the user's allowance. An automatic return applies to a different case, a request that fails through a service-side problem before Claude has begun to respond. In that situation the user does nothing, and the amount the request would have consumed is restored to their Claude for Government usage allowance.